**`credential_host_restricted` on a domain entry: order of remedies**

Resolving `credential_host_restricted` after a domain entry request takes one of two actions: drop the blocked host from the request, or change the block entry in claude.ai. Should claude.ai not list the block entry, ask your Anthropic account team. These steps apply to the form of the error whose message begins with `match.hosts`, returned by the Claude Tag API, a beta for Claude Enterprise organizations only.